Priya runs operations at a logistics firm whose staff spend most of the day in Slack. She wants an AI assistant that joins the conversations her team is already having, and she needs to know whether her company's plan would cover it.

The product that fits is Claude Tag, written as @Claude. It is Anthropic's way of bringing Claude into Slack: a person tags Claude in a thread or channel, and Claude reads the thread, understands the full context and reacts in real time.

Eligibility depends on the plan. Claude Tag is available for Claude Enterprise and Team customers in Slack. If Priya's firm is on either of those two plans, it can bring Claude into a channel, and her colleagues call on it by typing @Claude.